A solo security researcher has been approved, as a private person, to use Claude for defensive cyber work. Before she starts, she is curious what happens to her prompts and whether she can ask for a setup in which nothing she sends is kept.

That option does not exist for her grant. Under Defense Access for Individuals in Anthropic's Cyber Verification Program, all traffic under the grant is retained and monitored, and zero data retention is not available. The rule says all traffic, so she should assume every request she makes under the grant is kept and subject to monitoring. Because individuals are eligible only for Defense Access, she has no other Cyber Verification Program access level to choose as an individual.